**Can I get autocomplete on the result fields when I hand-write a JSON schema for Claude in TypeScript, or must I declare a separate interface?**

A hand-written schema needs no separate interface. Declare it with `as const` when you pass it to `jsonSchemaOutputFormat()`, the Claude TypeScript SDK helper for structured outputs with plain JSON schemas. TypeScript then derives the type of `parsed_output` from the schema itself:

```typescript
format: jsonSchemaOutputFormat({
  type: "object",
  properties: {
    title: { type: "string" },
    urgent: { type: "boolean" }
  },
  required: ["title", "urgent"],
  additionalProperties: false
} as const)

// response.parsed_output: { title: string; urgent: boolean } | null
```

The inferred type includes `null`, so check for that before reading fields. Inference doesn't carry over to a schema that you import or generate. In those cases `client.messages.parse()` gives you a `parsed_output` typed as `unknown`.